A two-person team behind a veterinary scheduling tool is putting together a Claude plugin. They have written careful instructions about how appointments should be booked, but they can't work out which part of the bundle actually talks to their scheduling system.

In a Claude plugin, that job belongs to the MCP server. It is the piece that reaches the developer's product, and the team has to build and host it themselves. The plugin's `.mcp.json` file points at that server. Any skills the team includes play a separate role: they teach Claude how to use the server.

For this team, the work splits three ways. They host an MCP (Model Context Protocol) server that gives Claude access to the schedule, they make `.mcp.json` point to it, and they put their booking guidance into skills so that Claude knows how to work with what the server offers.